Two siblings who build mobile apps together compared notes. Lena, on Claude Pro, saw Claude Code finish a step after her session ran out on Monday, but on Wednesday it didn't. Her brother Jonas, on Max, got that extra moment both days.

The difference comes from the Claude Code wrap-up allowance, a small, capped amount of usage that lets an in-progress response finish its step at the five-hour session limit. On Pro it applies up to once per weekly usage period. On Max it can apply each time the five-hour session limit is reached, within the weekly limit.

Verified Ultra accounts have no five-hour limit, so the allowance doesn't apply to them. An Ultra account with a temporary limit gets it the same way as Max until that limit is removed. The rollout is gradual, so some accounts may lack it.